Anthropic's legal adoption roadmap says that Claude skills begin compounding across teams over time. A skill built for one practice area can be adapted for another when their work shares structure. Its example is a commercial contract review workflow and an employment contract review workflow, which share most of their structure. Adding a second practice group usually goes faster than the first, and the firm's skill library grows.